An astrophysics graduate student already logs in to the department's Linux cluster with a key pair, and that is how the standalone Claude Science app reached it too. He would like to keep working that way now that Claude Science (beta) lives in Claude.

He can. SSH is still supported: he connects the cluster again from the Claude desktop app, using his existing SSH key. One behavior also carries over from the standalone app and deserves care: shell commands over SSH run without a sandbox. Remote control, the recommended alternative, runs code in a sandbox by default that limits which files and sites it can reach.

On Team and Enterprise plans, SSH is on by default, although it isn't available to every organization yet. HIPAA organizations have their own steps for SSH.